**I saw the names Tomer Aharon and Gal Dubinski on that Marketing Brain plugin for Claude. Does that mean the two of them actually read my question and reply?**

No, they don't. Marketing Brain - SaaS, eCommerce & Sales, the plugin that Poptin publishes in the Claude marketplace, gives you two AI-simulated founder perspectives. Those perspectives are inspired by the public work of Tomer Aharon and Gal Dubinski, which is why their names appear. Poptin's listing states the limit directly: "The founders don’t participate." What you receive is therefore generated by AI in the form of two founder viewpoints, and it is not a reply written by Aharon or Dubinski themselves.